**A teammate insists that Claude's message threads are "prompt caching done automatically." True?**

Your teammate is mixing up two features. A message thread (a beta feature of the Claude Messages API) stores the conversation on the server for a short while so that you don't resend it on each turn. It caches nothing on your behalf. Prompt caching still depends on cache breakpoints that you choose, just as you would in a conversation with no thread. Some caching limits do differ inside a thread. For example, `system` and `tools` are sent only on the create request that starts the thread, so any `cache_control` on them has to go there too.